`LegacyEnumSchema` is the type through which SEP-1330, a Model Context Protocol (MCP) proposal created 2025-08-11, maintains backwards compatibility for elicitation enums during the migration period. It retains the non-standard `enumNames` property for display names.

```typescript
export interface LegacyEnumSchema {
  type: "string";
  title?: string;
  description?: string;
  enum: string[];
  enumNames?: string[]; // Titles for enum values (non-standard, legacy)
}
```

Implementations using `enumNames` continue to work until a protocol-wide deprecation strategy is implemented and this schema is removed. SEP-1330 is preserved as a historical record, so the current specification has the final word.